Where should a team look when deciding which conduct rules to write into a support chatbot's prompt on the Claude API? The prompt should spell out the important things Claude must and must not do with customers. In Anthropic's Python insurance example, these include staying with listed products and making no unauthorized promises. A company may already have material to draw such instructions from, and Anthropic names two possible places: brand guardrails and support policies.